Claude Opus 5.5 can stress-test a personal financial plan, a retirement plan for instance. The model runs the plan against a full range of possible outcomes, follows each risk as it cascades into the other parts of the plan, and constructs a working model that the user is able to adjust. Its outputs rest only on the documents and inputs that the person supplies. Any strategy it suggests should therefore go to a qualified financial professional, such as a fee-only financial planner or a CPA, for review before the person acts on it.